**`--nested-model-access` on the Claude Code self-hosted runner**

`--nested-model-access` is an option of Claude Code's self-hosted runner, and version 2.1.348 changed it in a way the changelog marks as breaking. The option works again as it did in version 2.1.346. That means there is no nested model access under server-managed settings or under Anthropic-managed git.